**Q: I uploaded a file earlier and want my deployed agent to have it in its container. How do I attach it with Terraform, and where will it end up if I don't pick a location?**

Use `resources.file` on the `anthropic_beta_deployment` resource of the Anthropic Terraform provider. It takes two strings. `file_id` is the ID of the previously uploaded file, and `mount_path` is the path where it is mounted in the container. Leave `mount_path` out and the file is mounted at `/mnt/session/uploads/<file_id>`, with the file's own ID as the last part of the path. The `file` attribute within `resources`, relying on that default, looks like this:

```terraform
file = {
  file_id = var.uploaded_file_id
}
```